AI Fluency for Scientists (beta) on Claude Academy asks learners in lesson 15 to notice how far one piece of feedback reaches. The learner criticizes only the weakest of five experiments and asks Claude for improvements to all of them. According to the course, Claude improves several experiments, not only the one criticized, and it probably tried to generalize the feedback so that it could apply it to the others too.